Thinking blocks can still show up in a Claude Sonnet 5.5 response after thinking has been turned off. They hold the short updates the model writes between tool calls, while no thinking happens before it responds. This is how `thinking: {type: "between_tools"}` behaves, and it is the value the Claude API names in the 400 that it returns when Claude Sonnet 5.5 receives `{type: "disabled"}`. A developer can also leave thinking on and pick a lower effort.